**Downloading what an Artifact contains now**

For the current content of an Artifact, the Claude Compliance API needs no version identifier in the path, only the `artifact_id`. The response body is the content itself, streamed in chunks, and it does not carry a `Content-Length`. The endpoint that does this is Download Code Artifact Content, reached with a GET request to the Artifact's `/content` path:

```
GET /v1/compliance/apps/code/artifacts/{artifact_id}/content
```